`created_at[gt]` and `created_at[lt]` are optional query parameters on the Claude API's beta List Dreams endpoint, `GET /v1/dreams`. The first keeps only dreams created after the given time, and the second keeps only dreams created before it. Each takes an RFC 3339 date-time string, and each bound is exclusive, so a dream created at exactly the stated moment is not returned.

```
GET /v1/dreams?created_at[gt]=2019-12-27T18:11:19.117Z
```